**Naming the sender helps, but only partly**

Telling the agent who wrote a passage that your application passes along makes that passage less risky, though some risk remains. Even with the origin stated, the `auto` permission policy may read the words as your own instruction. Tool results aren't the only way outside text gets in: in Claude Managed Agents, a beta using the `managed-agents-2026-04-01` header, relayed text of this kind reaches the agent through a `user.message` event.